**`repository_renamed`: cause and fix**

`repository_renamed` is the error that accompanies a `400` when a Bundle repository update in the Claude Tag API names a repository by a name it no longer has on GitHub. A transfer to another connected GitHub organization can produce it as well. To recover, read `error.details.current_names`, a mapping from each former name to the current one, correct your list with it, and send the update again. The API is in beta and limited to Claude Enterprise organizations.